**Q: Which packages and environment variables does the Zoom plugin's Node.js WebSocket example need?**

The Node.js WebSocket example in the Zoom plugin guide "Retrieve Meeting Details and Subscribe to Events" uses two packages. `axios` makes the HTTP requests for the OAuth token and the meeting details, and `ws` opens the WebSocket connection.

```javascript
const axios = require('axios');
const WebSocket = require('ws');
```

It reads four environment variables. `ZOOM_CLIENT_ID` and `ZOOM_CLIENT_SECRET` form the Basic credentials for the token request, and `ZOOM_ACCOUNT_ID` is sent as `account_id` in that request's body. `ZOOM_WEBSOCKET_SUBSCRIPTION_ID` holds the subscription ID from the Zoom Marketplace portal and goes into the connection URL.